**Branch behavior in Claude Code Action**

Claude Code Action (`anthropics/claude-code-action`) chooses where Claude's commits go according to the context in which it was invoked:

- **Open pull requests**: Claude pushes directly to the existing PR branch.
- **Closed or merged pull requests**: Claude creates a new branch, because it cannot push to closed PR branches.
- **Issues**: Claude always creates a new branch with a timestamp.

A new branch that appears after a comment on a closed PR is therefore expected.